"Which of our routes could lose reasoning on inherited chats?" asks the lead developer of a podcast show-notes tool. Her router spreads work across several Claude models, and part of the chat history was generated under a freelancer's account.

The Claude API can drop a thinking block (Claude's reasoning from an earlier turn) when another account produced it and that account is no longer in good standing. The model that receives the request decides whether the rule applies, so she compares each route with this list:

* Claude Fable and Claude Mythos models
* Claude Opus 5.6, Claude Opus 5.5, and Claude Opus 5
* Claude Sonnet 5.6 and Claude Sonnet 5.5
* Claude Haiku 5.5

On those routes a drop doesn't fail the request, and the model replies without that block's reasoning. Claude Opus 5 is covered even though it isn't among the models with preserved thinking.